**Post-incident review: a nightly job kept running after its role was removed**

*Setting.* A team used Managed Agents on Claude Models on Google Cloud (Anthropic managed), the Anthropic-operated Claude API behind Google Cloud IAM. A service account with `roles/claude.user`, the project role that API callers need, had created one deployment with scheduled runs and one long session.

*What happened.* The nightly job began producing bad reports. The on-call engineer removed the service account's role and expected all agent activity to end. The session carried on, and the deployment ran again that night.

*Cause.* The platform checks access at the moment a session or deployment is created and does not check while it runs. A deployment also does not re-verify its creator's access on each scheduled run. Revoking the role therefore stopped neither one.

*Resolution.*

1. A second engineer, whose identity still had access, sent the session a `user.interrupt` event with nothing else alongside it.
2. After the session reached `idle`, she archived it. Deleting it was the other option at that point.
3. She paused the deployment. Archiving would also have stopped it.

*Contributing factor.* The on-call engineer lost time trying to open the Claude Console with `roles/claude.user`. Among predefined roles, only `roles/claude.admin` opens the Console, and the same role is required for organization-level routes (paths starting `/v1/organizations/`).

*Action items.* The on-call guide now lists the interrupt and the pause as the stop procedures, performed through the API where possible, and treats role removal as a separate step.